**How conversations with Anthropic's buying agent end**

Anthropic's buying agent, the Claude-powered chat that handles inbound sales questions, closes each conversation in one of three ways, according to Carl Johnson of Anthropic:

- **Purchase:** the buyer goes straight to checkout.
- **Hand-off:** for larger or more complex deals, the agent passes the buyer to a rep along with the full conversation details.
- **A quick answer:** sometimes this is all that a customer needs.